**Q: How does a modernization effort usually get from a small pilot to the whole company? Rough schedule?**

According to Anthropic's Code Modernization Playbook, the journey from initial pilot to enterprise-wide transformation typically follows a predictable pattern that organizations can plan around. It is a phased approach, intended to let teams build confidence and expertise while minimizing risk. The playbook gives an example timeline with four phases: weeks 1-2, weeks 3-4, weeks 5-8 and month 3+. In that example, teams first pick a low-risk legacy system, then build a proof of concept, then complete a first full migration, and from month 3 onward expand to more complex systems.